Getting from a research objective to a scheduled conversation takes several pieces of work: producing a discussion guide from the objective, building and refining the questions, recruiting a targeted audience and setting the schedule. Each of these can be done from Claude through the Remesh connector, which links to a user's workspace on Remesh, a research platform for structured conversations with hundreds of participants.